**Which app version works with Opus 5.5?**

Elena, a freelance translator, hears from a friend that Claude Opus 5.5 is worth trying. She hasn't updated her desktop app since mid-September and wants to know whether her copy is recent enough.

Support for Claude Opus 5.5 was added in Claude Desktop v2.2553.13, released on 2026-09-21 with bundled Claude Code version 2.1.280. The addition appeared among the app's General changes, not under the changes specific to Code, Cowork or third-party deployments. The releases just before it, v2.2553.0 (2026-09-17) and v2.2553.1 (2026-09-18), predate that support. If Elena's version is one of those or older, she needs v2.2553.13 or later. Support for a different model, Claude Sonnet 5.5, arrived afterwards in v2.9939.4 (2026-09-27).